Someone who keeps documents in a NetDocuments repository and wants to find and pull them up while working in Claude can look to the Claude marketplace for a plugin built for that job. According to its listing, the plugin offers secure access to those documents, with search and retrieval happening directly from Claude. It takes the name of the repository it connects to, NetDocuments, and its page is claude.com/marketplace/plugins/netdocuments.